Some replies from a climbing gym's membership assistant render with neat references to the gym's policy text, while others make the page fail. The developer's loop assumed that every piece of the answer from `claude-opus-5-6` carries a list of references.

In a Claude API response read through the C# SDK, citations live on each text block, in `TextBlock.Citations`. That property is null when the block cites nothing, so the loop needs a fallback: `text.Citations ?? []`. Each entry is a `TextCitation`, a union type whose `.Value` holds the specific kind of location.

```csharp
foreach (var block in response.Content)
{
    if (!block.TryPickText(out var text)) continue;
    Console.WriteLine(text.Text);

    foreach (var citation in text.Citations ?? [])
    {
        switch (citation.Value)
        {
            case CitationCharLocation c:
                Console.WriteLine(c.CitedText);
                break;
        }
    }
}
```

`CitationCharLocation` is the kind used for plain text documents such as this policy.